`fallbacks:` and `betas:` are the two named arguments that enable server-side refusal fallbacks in the Anthropic PHP SDK. The first lists the model that handles a refused request, and the second sends the beta header. Both are passed to the beta method, `$client->beta->messages->create()`.

```php
$message = $client->beta->messages->create(
    model: 'claude-fable-5-2',
    maxTokens: 16000,
    messages: [['role' => 'user', 'content' => 'What is the capital of France?']],
    fallbacks: [['model' => 'claude-opus-4-8']],
    betas: ['server-side-fallback-2026-07-01'],
);
```